The Do Not Sell My Information page at https://fullenrich.com/optout is one of two routes by which individuals can ask FullEnrich for opt-out or deletion. The other is to contact support@fullenrich.com. Neither route requires a FullEnrich customer account. FullEnrich, which offers a B2B contact search and enrichment plugin in the Claude marketplace, says that it handles these requests directly and that it removes the personal data it holds in response to deletion requests.